**Q: A coworker told me that you can get a Lyrenth API key without paying and that signing up is quick. True?**

Your coworker is right. Lyrenth offers a free API key at https://lyrenth.com/signup, and its listing in the Claude marketplace says that getting one takes about a minute. That time estimate is Lyrenth's own. Lyrenth is the plugin that turns any public URL into an AIDocument, which is clean Markdown plus the page's title, description and structure, with navigation and boilerplate stripped. To see your plan tier, credits used, credits remaining and reset date, call the plugin's `check_usage` tool.